# Worked Example: A Long-Running Coding Agent That Runs as an AWS Role

A team wants an agent in Claude Managed Agents that carries out long refactoring jobs and whose runs execute as one of the team's AWS IAM roles. The agent is created with the Claude API's Create Agent endpoint, which is in beta.

**Step 1: pick the model.** The team compares four candidates. `claude-haiku-5-5` is the fastest model for high-volume, real-time tasks, which does not describe this job. `claude-sonnet-5-6` is an efficient model for coding and agents. `claude-fable-5-2` is built for the most ambitious work in coding, enterprise workflows and the sciences. `claude-opus-5-6` offers powerful intelligence for coding, knowledge work and long-running agents, and the team selects it.

**Step 2: set effort.** The `effort` field in the model config object decides how hard Claude works on each inference call. Left out at creation, it would resolve to the default for `claude-opus-5-6`. The team prefers an explicit value and writes `"high"`; `{"type": "high"}` would be accepted as well. A later update that omits `effort` keeps this stored value.

**Step 3: attach the role.** The `execution_identity` object gets `type: "aws_role"` and a `role_arn`, which is the role's ARN and may be up to 2048 characters long.

```http
POST /v1/agents
anthropic-beta: managed-agents-2026-04-01

{
  "name": "Refactoring agent",
  "model": {"id": "claude-opus-5-6", "effort": "high"},
  "execution_identity": {
    "type": "aws_role",
    "role_arn": "arn:aws:iam::123456789012:role/my-agent-runner"
  }
}
```